Anthropic's July 16, 2026 guide "How Anthropic runs large-scale code migrations with Claude Code" argues that AI agents lower the career risk that language migrations carried for software engineers. In the past, an engineer could maintain two parallel codebases for quarters or years, and if the end result was 90% parity, the headache was bigger than at the start. Now, the guide says, the worst case is deleting the branch and trying again.